The operations manager of a growing design agency handles new hires, departures, temporary system permissions and a steady stream of everyday questions from staff. He wonders whether one tool could take on all of these, or whether each needs its own.

According to its Claude Marketplace listing, Serval covers that range. Serval is an AI-native service management platform powered by Claude, and the listing says it "automates employee requests, onboarding and offboarding, just-in-time access, and more." For the manager, arrivals and departures fall under onboarding and offboarding, the temporary permissions fall under just-in-time access, and the everyday questions are employee requests. The automation rests on workflows: an admin describes a need in plain language, Serval's AI agent Catalyst builds the workflow, and an admin reviews and publishes it.